**What the subagent stall watchdog does when it fires**

`CLAUDE_ASYNC_AGENT_STALL_TIMEOUT_MS` controls Claude Code's subagent stall watchdog, which TypeScript Agent SDK applications configure through the `env` option of `query()`. The watchdog's timer resets on every stream event. When the timer runs out, Claude Code aborts the subagent and reports the stall to its parent. If the subagent was running in the background, Claude Code also marks its task as failed and attaches any partial result.